**Attach simulator without granting Claude access**

**Attach simulator**, in Claude Code Desktop's iOS Simulator pane (public beta on macOS), opens a permission screen where you can decline Claude's access and still use the device:

* If **Always allow** is shown, click **Cancel** beside it.
* If **Continue** is shown, click it, then click **Cancel** in the dialog that follows.

The device attaches and works for your own taps. Claude's access stays off at least until you restart the desktop app. After a restart, Claude might use the device without asking in Bypass permissions mode.